**Q: With an org:admin token, can I disable any federation rule for a workspace over the API, or are some off limits?**

It depends on the rule's `oauth_scope`. With an OAuth token, the Claude API's beta Remove Federation Rule Workspace endpoint, `DELETE /v1/organizations/federation_rules/{federation_rule_id}/workspaces/{workspace_id}`, can manage workload identity federation rules whose `oauth_scope` is `workspace:developer` or `workspace:inference`. For a rule with any other scope, you may need a Console session.

Two separate scopes are involved here, and they are easy to confuse. `org:admin` is the scope that your own OAuth access token must have in order to call the endpoint. `oauth_scope` is a property of the rule you are disabling, and it determines whether an OAuth token can manage that rule.